Fast mode is a Claude Code feature, and it isn't available in Claude for Government. People who use Claude Desktop on Claude for Government can still switch among the models that their organization-assigned seat tier lists in the model picker, but they cannot use Claude Code's fast mode there.